Take an ECDSA root with 200 days of validity left whose key is protected by a passphrase. On a Claude Enterprise MCP tunnel, one certificate option asks that more than 90 days remain on the certificate authority (CA), which this root satisfies, and asks for an ECDSA-only key with no passphrase, which it doesn't. Both conditions are specific to the option named **Your own CA**.